**Stakeholder alignment in Anthropic's Enterprise AI Transformation Guide for Retail**

Stakeholder alignment, as Anthropic's Enterprise AI Transformation Guide for Retail defines it, means securing support from nine groups: executive leadership (Chief Executive Officer, Chief Financial Officer, Chief Operating Officer); merchandising and product leadership; marketing leadership; store operations leadership; technology leadership (Chief Information Officer, Chief Technology Officer, Chief Digital Officer); supply chain and logistics; customer service leadership; department heads in key pilot areas; and frontline staff. Of the last group, the guide says they "will ultimately determine whether AI tools succeed or fail."